Two revenue figures appear in Anthropic's customer story about one AI workspace company. The first is more than $250 million in annual recurring revenue, reached after an early 2025 pivot to a Claude-driven agent. The second, given where the story describes the outcome, is growth past $200 million in annualized revenue, which that agent helped bring about. The company is Genspark, and the agent behind both numbers is its Super Agent.